Contract developers at an engineering firm work on Windows virtual desktops that can't run a virtual machine inside them. The infrastructure lead wonders whether this rules out Claude Desktop.

It doesn't. Running a virtual machine within the virtual desktop calls for nested virtualization, and Claude Desktop installs and starts without it. In the Code tab, where Claude Code lives, local, cloud, and SSH sessions all work on a Windows virtual desktop (VDI) with no nested virtualization.

Two features are the exception. Cowork, which handles longer agentic work, and WSL sessions each use a virtual machine inside the virtual desktop, so both need nested virtualization. The lead can give the contractors local, cloud, and SSH sessions now, and plan for nested virtualization only if they need Cowork or WSL sessions.